**Q: My early profiling says a small Claude model will probably win on cost. Can I start the search at the bottom tier and skip the big ones?**

No. That profiling is the round-0 diagnostic, which reads output-token share, turns per task and effort sensitivity before you test new configurations. It decides where your eval repeats get spent. It never decides where the search enters the grid of model tiers and effort levels.

The staircase walk, which steps down a tier on a pass and up in effort on a fail, always begins at the highest cost-plausible new-generation Claude tier at low effort. If your profile is input-heavy, single-shot and effort-flat, act on it by reserving repeats for the bottom tiers and expecting to reach them quickly from the standard entry cell.